**A weekly CSV export over web interface automation**

Automation that operates a tool through its web pages breaks any time the page changes, and the owner receives no warning when that happens. A CSV exported by hand once a week is less automatic but, in the phrase offered to the owner, is "Less clever, still working next year." Explaining that trade-off and asking for the weekly export is the good example in the build-connector skill of Anthropic's Small Business plugin, which rejects picking a screen-level workaround merely for being more automatic.